**Q: We already keep call transcripts in Gong, and a few of us use Granola. Can Claude Meetings send its transcripts over to tools like those?**

At launch that ability was described as coming soon. In its November 12, 2026 announcement of Claude Meetings, Anthropic said it was working with partners like Gong, Attention, Granola, Fireflies.ai, Otter and Plaud so that users would soon be able to send a meeting's transcript to the tools their team already uses. Both of the products you mention are among the named partners. Anthropic gave no date beyond "soon." At the time of the announcement, each meeting's transcript was kept on that meeting's page in claude.ai.